Two manufacturers use the same maintenance-assistant product, and each keeps its own storage bucket. Only one of them created an encryption key and sent back its details. The product's C# provisioning code treats a key as mandatory, so the developer is stuck on the second manufacturer.

A customer's key is optional when Claude Platform links an Enterprise Frontier Safeguards (EFS) workspace to that customer. On the Admin API create-workspace call, `external_key_id` is set to the customer's key only if one was registered. The names by SDK are `externalKeyId` in Java, `externalKeyID` in PHP, and `ExternalKeyID` in both C# and Go.

The fix is a condition: set `ExternalKeyID` for the first manufacturer and leave it unset for the second. Attaching a key is permanent, and Anthropic's record of it can't be deleted, even after the workspace is archived and the user profile is deleted.